# Questions from developers running Claude Code on Amazon Bedrock

**Why can't I use `/logout`?**
Claude Code makes the command unavailable on Amazon Bedrock, because authentication there is handled through AWS credentials.

**Can Claude Code use its WebSearch tool in my session?**
No. WebSearch is not available when Claude Code runs on Amazon Bedrock.

**How do I see which AWS region is in use?**
The `/status` command reports the resolved region. If the value came from your AWS config files or from the default fallback, `us-east-1`, the output also says where it came from.

**I set `ANTHROPIC_SMALL_FAST_MODEL_AWS_REGION=us-west-2` and nothing changed. Why?**
That optional variable overrides the AWS region for the small/fast model on Bedrock and Mantle. On Bedrock it depends on a second variable: it has no effect until `ANTHROPIC_DEFAULT_HAIKU_MODEL` or the deprecated `ANTHROPIC_SMALL_FAST_MODEL` is set.

```bash
export ANTHROPIC_DEFAULT_HAIKU_MODEL='us.anthropic.claude-haiku-4-5-20251001-v1:0'
export ANTHROPIC_SMALL_FAST_MODEL_AWS_REGION=us-west-2
```

**My `awsAuthRefresh` command didn't run. Is it broken?**
Possibly not. `awsAuthRefresh` is the setting that holds a command, such as an SSO login, for renewing expired AWS credentials. Claude Code first verifies the expiry with an STS `GetCallerIdentity` call, and credentials that still work cause it to skip the command.

**Does that STS check respect my proxy?**
Yes. Claude Code sends it through your proxy configuration, and both `HTTPS_PROXY` and `NO_PROXY` apply.